**Which kinds of documents can I give Claude? I have a pile of spreadsheets, ebooks and Word files.**

Claude accepts ten document types for upload: PDF, DOCX, CSV, TXT, HTML, ODT, RTF, EPUB, JSON and XLSX. Your Word files will go through if they are DOCX, and your ebooks if they are EPUB or PDF. Spreadsheets need a closer look. CSV files carry no special condition, but XLSX files can only be uploaded after you enable code execution and file creation in your account. If an Excel workbook in XLSX format won't attach, check that setting first.